**Which file is wrong when the proxy logs `no route for host`? This is the Docker Compose install of an MCP tunnel for Claude Enterprise, and I have two YAML files that both seem to list servers.**

Edit `config/mcp-proxy.yaml`. Open `config/tunnel-client.yaml` next to it and read the names under `servers`. Each of those names needs a route in `config/mcp-proxy.yaml`, so add one for every name that lacks it. For example, if three names sit under `servers` and only two have routes, add a route for the third. Apply the change once you've saved the file.